**Q: Honestly, we've never written down our rules for AI use. Everyone just sort of knows them. Do I need to draft a formal document before running the ai-governance-legal interview?**

No document is needed. The cold-start-interview skill of the ai-governance-legal plugin, in Anthropic's claude-for-legal repository, says most teams have implicit red lines but rarely write them down. It describes the use case registry, the record of which AI uses are approved, conditional or never allowed, as the equivalent of the DPA (data processing agreement) playbook for AI governance.

When you have nothing on paper, the skill has Claude extract the registry conversationally from examples. Claude offers scenarios, and you say whether each would be "a yes, a conditional yes, or a hard no at your company."